# Worked example: an analyst travels with unified Claude

Priya is a finance analyst at a company on Claude Enterprise that has turned on unified Claude, where chat and Cowork are a single experience. She raises four issues with the helpdesk during a trip.

**Checking a task by phone.** She asked Claude on her desktop to analyze a spreadsheet and write a short memo, then left for the airport. Tasks run in the cloud, so she can pick this one up on web or mobile, provided her organization allows it.

**Reaching her computer.** From her phone she tries to use her office computer and can't. The helpdesk checks **Remote control**, and whether **Require Trusted Devices** needs her to verify the device. It looks at both the organization setting and her role.

**Scheduled work.** Most scheduled tasks keep running with no changes after the move. One of hers reads files on her computer, though. Claude works with local files through the Claude desktop app, if the organization allows it, and a scheduled task that uses files or tools on a computer needs that computer on with the app open. Her connectors, skills and plugins carried over, but some local tools also need the desktop app open. When she finds she can't create a new scheduled task, the helpdesk checks **Scheduled tasks**, again for the organization and for her role.

**Sharing the memo conversation.** Sharing fails. This conversation used its sandbox, and such a conversation can be shared only when **Share chats** and **Share cloud sessions** are both on in Organization settings. The helpdesk finds the first on and the second off, which explains the failure.